# Worked example: from two answers to a settings file

The plugin-dev toolkit for Claude Code plugins includes an example command, create-settings-command.md, that turns a user's choices into `.claude/my-plugin.local.md` (`my-plugin` is a placeholder name). This walkthrough follows a user who enables the plugin and picks Standard validation.

**Asking.** The command calls the AskUserQuestion tool with a JSON object holding a `questions` array. The first entry looks like this:

```json
{
  "question": "Enable plugin for this project?",
  "header": "Enable Plugin",
  "multiSelect": false,
  "options": [
    {
      "label": "Yes",
      "description": "Plugin will be active"
    },
    {
      "label": "No",
      "description": "Plugin will be disabled"
    }
  ]
}
```

Every question carries `question`, `header`, `multiSelect` and `options`, and every option has a `label` and a `description`. Setting `multiSelect` to false makes the question single-choice. The second entry asks "Validation mode?" and offers Strict (maximum validation and security checks), Standard (balanced validation, marked recommended) and Lenient (minimal validation only).

**Parsing.** Answers are keyed by question index, written as strings. For this user, `answers["0"]` is Yes, the enabled choice, and `answers["1"]` is Standard, the mode.

**Writing.** The template maps Yes to `enabled: true` (No would give false) and records the mode in lowercase as strict, standard or lenient. Filled in, the file reads:

```markdown
---
enabled: true
validation_mode: standard
max_file_size: 1000000
notify_on_errors: true
---

# Plugin Configuration

Your plugin is configured with standard validation mode.

To modify settings, edit this file and restart Claude Code.
```

The YAML frontmatter holds four fields, two of which come from the answers. The markdown body below it describes the configuration and explains how to change it.